HTTP redirect handling for MCP traffic in Claude Code tightened in version 2.1.299 (October 14, 2026). Requests to claude.ai's connector proxy and to Anthropic-hosted MCP servers stopped following redirects, while redirects issued by a connector's own server were unaffected. MCP requests in cloud sessions and self-hosted runner sessions also stopped following redirects from the session's MCP proxy.